"We're not programmers, so what would we even do with it?" a sales director asks when his company considers giving every employee an AI assistant. Doppel, a platform that stops phishing and other social engineering attacks, offers examples from outside engineering. According to Anthropic's case study, everyone at Doppel has access to Claude and every team uses it in some way. Sales uses Claude to turn a narrative into a technical document, and to red-team an argument, meaning to attack it for weaknesses, before it reaches a customer. Marketing uses it to find keyword and content gaps in SEO (search engine optimization) data. Claude also answers product support questions in Slack. The two sales uses are the closest match to the director's own work.